# Questions About Trying Two Approaches with Claude Code Forks

*After an hour of discussing a parser rewrite, I want two designs prototyped. Why use forks?*

A fork is a subagent that begins with the entire conversation so far, which makes it a fit for trying several approaches in parallel from one starting point. Neither prototype needs the hour of background explained again.

*Is that cheaper than briefing two fresh subagents?*

For tasks that need the same context, yes. The parent conversation and its fork have identical system prompts and tool definitions, so the fork's first request reuses the parent's prompt cache. A fresh, non-fork subagent has a cache of its own and doesn't get that reuse. Forks still send their own requests, which count toward the same usage limits as your main conversation.

*Both prototypes will edit files. Do those edits land in my working copy?*

They don't have to. If Claude spawns the fork through the Agent tool, it can include `isolation: "worktree"`. The fork's file edits then go to a separate git worktree, not your checkout.

*Can Claude start forks without my typing a command?*

Yes, while fork mode is on. Fork mode is the default from Claude Code v2.1.302. Interactive terminal sessions got that default earlier, from v2.1.232.

*How do I start one myself?*

Type `/subtask` and the task, regardless of fork mode:

```text
/subtask draft unit tests for the parser changes so far
```

With agent view turned off, `/subtask` isn't available, and `/fork` starts the forked subagent.